Order of operations tripped up a developer at a fitness-class booking service. An organization admin issued her a Claude Console admin credential in the morning and switched on activity recording in the afternoon. She now wants her Slack bot to post new organization events using that morning credential.

The events come from the Activity Feed of the Compliance API. For Activity Feed access, an organization admin creates a Console Admin API key in Claude Console. That key carries the `read:compliance_activities` scope only if the admin creates it while the Compliance API is enabled for the organization.

The morning key predates enablement, so it lacks the scope. The working sequence is:

1. Confirm that the Compliance API is enabled for the organization.
2. Have an organization admin create a new Admin API key (`sk-ant-admin01-...`) in Claude Console.
3. Give the bot the new key.